**What's in `execution_identity` on a Bedrock agent? Same thing as the creator?**

It is a separate field. In the example response of the Get Agent (Amazon Bedrock) endpoint, which retrieves a Managed Agents agent in the Claude API beta, `execution_identity` is an AWS IAM role of type `aws_role`, given by a `role_arn`:

```json
"execution_identity": {
  "role_arn": "arn:aws:iam::111122223333:role/ExampleAgentRole",
  "type": "aws_role"
}
```

The creator appears under `created_by`, which in the same example names a different role, `arn:aws:iam::111122223333:role/ExampleRole`, under the key `arn` and with the type `role_actor`. When parsing, look for `role_arn` inside `execution_identity`.